**Resources tab contents**

The Inspector's **Resources** tab, part of the Console session viewer for Claude Managed Agents, lists what a session has mounted or produced. It includes mounted files, repos, and memory stores with the memory changes made per session. It also shows the files in `/mnt/session/outputs` and the skills under `/workspace/skills`. The Inspector is a side panel toggled with `d`, and only Developers and Admins can open the viewer.